**If I run `/code-review` in Claude Code without giving it anything, what gets reviewed? And what happens if it can't fetch a PR?**

Claude Code 2.1.329 (November 19, 2026) changed `/code-review` with no target, on most models, to review the whole branch against the default branch. The same change fixed the command losing the diff on branches with several commits.

For pull requests, that release made two forms of the command stop without reviewing when `gh pr diff` is refused or fails. One is `/code-review` given a pull request URL, and the other is:

```
/code-review <pr number> --fix
```

If either form ends with no review, check whether `gh pr diff` works for that pull request.